**Claude Approvals check marked "Action required"**

The **Claude Approvals** check appears among GitHub's pending checks, marked **Action required**, when Claude Approvals is waiting for a person. Titles such as **Waiting on human review from any person (1/2)** and **Claude's approval still stands; dismiss it** belong to this group. The exception is observe mode, where check titles start with **(observe mode)**: the **Action required** listing described here holds only outside that mode.